A live auction site shows a pre-written lot description whenever Claude can't supply one. The fallback appears late, though, because the Go client quietly tries again before it reports the failure.

Those extra attempts are the Anthropic Go SDK's automatic retries, two by default for certain errors. The site would rather hear about the first failure and switch to its stored text, so retries should be off for everything this client sends. Pass `option.WithMaxRetries(0)` when constructing it:

```go
import (
	"github.com/anthropics/anthropic-sdk-go/v2"
	"github.com/anthropics/anthropic-sdk-go/v2/option"
)

func newClient() {
	client := anthropic.NewClient(
		option.WithMaxRetries(0), // default is 2
	)
	_ = client
}
```

An option given to `anthropic.NewClient` becomes the default for all requests, so each Claude API call from this client makes a single attempt unless an individual call passes its own `option.WithMaxRetries()`.